Your Claude API key can stay off the machine that runs a self-hosted sandbox worker in Claude Managed Agents (beta), even when that worker serves custom tools (tools implemented in your own code). The worker has to post each tool's result back, and a different credential permits that: the environment key. On Claude Models on Google Cloud (Anthropic managed), Google Cloud credentials take this role instead.